# Timeline: tools, skills and commands from Claude Code 2.1.247 to 2.1.250

This timeline follows selected changes to the tools, skills and slash commands of Claude Code, Anthropic's agentic coding tool, across three releases.

**2.1.247**

- The `SendFeedback` tool was added. It lets Claude draft a feedback report when something goes wrong in a session. The user reviews and sends the report from `/feedback`, and the `feedbackDrafts` setting turns the feature off.
- The `/claude-api` skill was updated to cover the Admin API. The covered areas are organization members, invites, workspaces, API keys, rate limit reports, workload identity federation and CMEK.
- `/claude-api cost-optimize` was added for existing projects. After profiling a project's Claude API spend, it goes through caching, token hygiene, batch, effort and model choice as cost levers, making one measured change at a time.

**2.1.248**

- The Workflow tool's prompt footprint shrank. Its script-writing reference moved into a bundled `workflow-authoring` skill, leaving a description of about 1k tokens where there had been 5.7k.
- Two `/loop` behaviors became always available: self-paced dynamic mode and the no-prompt autonomous default. This availability includes sessions on Bedrock, Vertex and Foundry.
- Anthropic telemetry export failures began logging at debug level as `[Anthropic telemetry]` instead of `[3P telemetry] OTEL diag error`, so that they are not mistaken for a failure of the user's own OTel collector.

**2.1.250**

- The changelog entry for this release has a single line: "Bug fixes and reliability improvements".